**Q: Who makes the Dataiku Headless plugin? I assumed Anthropic built it, since it shows an Anthropic badge in the Claude plugin marketplace.**

Dataiku makes it. The listing for Dataiku Headless in the Claude plugin marketplace carries the line "Made by Dataiku", which names the company behind the plugin. The badge you saw reads "Anthropic verified", and it appears on the same listing. These are two separate pieces of information: one tells you that Dataiku is the maker, and the other is a mark that the marketplace shows on the entry. The plugin itself is described as a way to connect your agent to Dataiku.